**Q: Does the OpusClip plugin for Claude only accept uploaded files? My recordings are already on YouTube.**

No, a file is one of two options. With the OpusClip plugin for Claude, you submit either a video file or a YouTube URL for AI clipping, the step in which a long video is turned into short clips. A recording that is already on YouTube can therefore go in by its link. Once the clipping has produced results, you can read the resulting clips and their transcripts. In both cases the plugin works on the footage that you provide: its Claude marketplace listing states that the input is your own submitted file or URL.